**What technical measures reduce sensitive data in Claude's training and answers?**

*Beyond policy promises, what does Anthropic actually do to sensitive data on the way in, and to personal data on the way out?*

Anthropic describes a measure for each end in its explanation for consumer products (Claude Free, Pro and Max, including Claude Code on those accounts). On the data side, it uses tools and processes derived from its work on privacy-preserving analysis tools to filter or obfuscate sensitive data. On the output side, its research in post-training techniques helps minimize how much personal data appears in what Claude produces. Note the verb: the techniques help to minimize personal data in outputs, and Anthropic still encourages users not to process personal data with its products.